**Deleting Anthropic's record of your bucket**

When you retire an Amazon S3 bucket from Enterprise Frontier Safeguards (EFS, beta), the thing you delete through the Admin API is the entry Anthropic keeps about the bucket. Your actual bucket is a different object. That entry is called the External Storage, and the Python SDK method that deletes it is `client.beta.organization.external_storage.delete`. Pass the record's ID and read `id` from the result:

```python
client = anthropic.Anthropic()

result = client.beta.organization.external_storage.delete(
    "estrg_01SDCCSbTxrXDpWc1phhtcfK"
)
print(result.id)
```